**Q: I was told the AI classifier listener in the email-agent demo from claude-agent-sdk-demos deletes spam and pings me about it. True?**

Neither part is right. When Claude returns the category `"spam"`, the TypeScript `smart_classifier` example archives the email, labels it "spam" and exits without sending a notification:

```typescript
if (classification.category === "spam") {
  await context.archiveEmail(email.messageId);
  await context.addLabel(email.messageId, "spam");
  return; // Don't notify for spam
}
```

In this code, `classification` is the structured result from `context.callAgent`, and `context` is the `ListenerContext` that the handler receives. The spam check comes first, so the early `return` also skips the later steps that star an email, apply suggested labels or call `context.notify`.